# Audit checklist: the October 7, 2026 cut-off for Claude Desktop managed configuration

Claude Desktop v1.40609.0 (2026-08-27) set October 7, 2026, 12:00 PM Pacific Time as the end of acceptance for a group of older values and forms. Use these searches on a configuration file.

**Authentication**
- [ ] `inferenceGatewayAuthScheme` set to `sso` becomes `inferenceCredentialKind: "interactive"`. Set to `auto`, the key is removed, since `bearer` is the default.
- [ ] On Vertex, `interactive` with `inferenceVertexWorkforceAudience` and without `inferenceVertexOAuthClientId` counted as Workforce Identity only until October 7, 2026. It means Google sign-in after that, so set `workforce` if Workforce Identity is the goal.

**Maps and permissions**
- [ ] `inferenceCustomHeaders`, `otlpHeaders`, `otlpResourceAttributes` and `bootstrapHeaders` are JSON objects, not strings or lists.
- [ ] `ask-session` is replaced by `ask` in `builtinToolPolicy`, `managedMcpServers[].toolPolicy` and `orgPluginSettings[].tools[].permission`.

**Entries in `managedMcpServers`**
- [ ] `source` and `transport: "builtin"` are gone.
- [ ] The `scopes` list has become `scope`.
- [ ] A GCC High tenant uses `azureCloud: "us-gov-high"` in place of `authorityHost`.
- [ ] `oauth` is `true` or an object, never a number or string.
- [ ] `oauth.scope` is one space-separated string, replacing `oauth.scopes` or a list.
- [ ] Every entry that is not a built-in server declares `"http"`, `"sse"` or `"stdio"` as its `transport`. Built-in Microsoft 365 and GitHub entries declare none.

Part of a corrected entry, with placeholder scope names:

```json
{ "transport": "http", "oauth": { "scope": "scope-a scope-b" } }
```

An entry left invalid after the cut-off makes its connector unavailable until someone rewrites it.